Request and token counts can climb for a customer's profile in the Claude Console while the cost beside them stays flat. Under Claude Platform OAuth linked billing (beta), this happens when the customer is paying for those requests. The User profiles page never reveals the customer's payments or rates. Its cost figure covers only what the app owner's organization owes for the profile's requests, ahead of any credits from Anthropic, and is labeled **Your spend**.